**Q: Out of the box, who receives my prompts when I run Claude Managed Agents on my own infrastructure? Would another provider get less of the conversation?**

With default settings, the Claude API receives them. It is the default inference provider, meaning the service that answers the server's model calls, and it is the only provider under which the self-hosted server connects directly to Anthropic. You can configure a different one.

Changing providers changes the recipient and leaves the conversation content as it is. Every model call delivers the conversation so far to the configured provider: prompts, tool inputs, and tool results.

A missing direct connection doesn't always remove Anthropic from the picture. With Microsoft Foundry, the server connects to Foundry, while Anthropic still operates the model and processes the calls.